Sandboxes in self-hosted Claude Managed Agents on Kubernetes can always reach your servers and the dispatcher that assigns them to sessions. What varies is everything else. Nothing more, not even DNS, is the default and is called `closed`. Access to a list of hosts you choose, via the egress gateway, is `gateway`. A DNS server plus the public internet is `publicInternet`. You select one in the sandboxes chart's `cma-values.yaml` through the value `egress.mode`.